# Self-Test: True or False on Claude Tag Bundle Credentials

Decide on each statement about the Claude Tag API's Bundle credentials, which are stored secrets applied to Claude's requests, before reading the verdict.

**1. Any organization can use the API if it sends the beta header.**
False. The beta, identified by the header value `experimental-claude-tag-2026-10-21`, is available only to Claude Enterprise organizations.

**2. A `bearer` credential may set `X-Key` and `x-key` as separate headers.**
False. Case is ignored in header names, and one credential can't use a name twice.

**3. A `bearer` credential can't override `Host`.**
True. The same ban covers `Connection`, `Content-Length`, `Keep-Alive`, `TE`, `Trailer`, `Transfer-Encoding` and `Upgrade`.

**4. `Proxy-Authorization` is allowed because the ban doesn't name it.**
False. Every header whose name starts with `Proxy-` is off limits.

**5. `last_used_at` always shows the latest use.**
False. It can run behind, and it is `null` until the credential is first used. Like `created_at` and `updated_at`, it uses RFC 3339 format.

**6. Adding `subject` to a `gcp_service_account_key` credential is all it takes for Claude to act as a Google Workspace user.**
False. `subject` carries the user's email address, but the service account also needs domain-wide delegation from a Google Workspace administrator. With `subject` omitted, Claude acts as the service account itself.

**7. A `display_name` containing `sk-ant-` is refused.**
True. Blank names are refused too, and the name has to stay on a single line.